**Q: How do I search raw logs through the Datadog API, and where can I see how long they're kept?**

Two calls run the same search, according to the `datadog-api` skill's endpoint reference in Anthropic's claude-tag-plugins repository. `POST /api/v2/logs/events/search` takes a JSON body, sketched here with field names only for `query`, `from` and `to`:

```
{"filter":{"query","from","to","indexes":["main"]},
 "sort":"-timestamp",
 "page":{"limit":50,"cursor":"..."}}
```

`GET /api/v2/logs/events` does the search through query parameters instead: `filter[query]`, `filter[from]`, `filter[to]`, `sort`, `page[cursor]` and `page[limit]`. Bracketed names like these need `curl -g` or percent-encoding. For retention, call `GET /api/v1/logs/config/indexes`, which lists the log indexes with their retention and filters.